**Worked example: one customer call with Claude's Sales plugin**

Dana, an account executive, has connected her calendar, email and CRM to Claude and added the Sales plugin. The plugin provides skills, which are saved instruction sets that each handle one task. She can call them from any chat with a slash followed by the skill's name.

The morning of a customer meeting, she types:

```
/call-prep
```

Claude produces a pre-call brief for the upcoming meeting. It covers who is attending, the account's history, context from transcripts of earlier calls, and the status of open opportunities. It also suggests discovery questions. Dana wants to check one statement about the account, so she asks where it came from. Claude can name the thread or record behind each point, which lets her go and read the original.

After the meeting she gives Claude her call notes (a transcript would also work) and types:

```
/call-summary
```

Three things come back: a draft follow-up email for the customer, a summary for her team's internal chat, and proposed updates to the CRM. The email is a draft and the CRM changes are proposals, so she reads both before using them. Whether Claude asks for approval before saving a draft or changing a record depends on her permission setting.